The `check-runs` listing for a commit, called through the GitHub CLI, gives the ID of the `Claude Code Review` check run that Code Review (Claude's managed pull request review service) creates. Substitute your repository owner and name for `OWNER` and `REPO`, and the pull request's head commit for `<commit-sha>`:

```bash
gh api repos/OWNER/REPO/commits/<commit-sha>/check-runs --jq '.check_runs[] | {id, name}'
```

Take the `id` of the entry named `Claude Code Review`. Where a commit has had several such runs, for instance after someone clicked **Re-run**, GitHub lists only the newest one.